**Allow attribution to individual users** is an organization setting in Claude Enterprise that is off by default. It determines whether a smart reports delegate, a member who runs reports on an assigned scope without being an admin, can see individual users' names or emails. Delegates see those details only when the setting is on. Smart reports are meant for understanding adoption and planning investment in Claude, and should not be used to evaluate individual performance or make employment decisions.